Editing only the `description` text in a JSON output schema may seem harmless, but the Claude API treats it as a schema change like any other. The next structured outputs request goes through a preparatory step before Claude runs, and with a large schema that step can make the response slower. It can also recur for a schema that was sent before with no edits. This step is schema compilation, which the API performs on JSON output schemas.